A developer at a travel agency has one agent planning itineraries and several helper agents checking flights and hotels. One helper seems stuck, and the developer wants to see what that helper alone is doing and stop it.

Multiagent orchestration in Claude Managed Agents, a beta feature under the `managed-agents-2026-04-01` header, separates the agents' activity for this kind of inspection. Each agent works in a session thread, and each thread has its own event stream. The developer can list the threads, read the events of the one in question, and interrupt or archive it. Tool permissions can also be handled across threads. Archiving matters for follow-ups: a subagent, meaning an agent that the lead delegates tasks to, has a thread that stays available until it is archived, and the lead can keep sending it follow-up messages until then.